Someone who wants a prioritized reading guide from Claude can spell out the topic, the search scope and the deliverable in one message. That means naming the review's subject, listing the specific things to understand, directing Claude to look in PubMed (connected beforehand) for the most relevant work of the last 5 years, and describing the output: a Word document with room for notes, colors by study type and a clear visual hierarchy. This is the pattern of the example prompt in Claude Academy's "Plan your literature review" use case, which applies it to the gut-brain axis in depression and anxiety.